RAG for projects (retrieval augmented generation) removes a ceiling that Claude projects used to have. Previously, the context window set a project's knowledge capacity, and once the content reached that threshold, nothing more could be added. With RAG, users on Pro, Max, Ultra, Team, and Enterprise plans can continue adding knowledge past that point, up to 10x more content, while the project keeps its full functionality.